**I added a plugin in Claude Desktop on my work laptop. Do I have to install it again on my home machine, or for the terminal?**

You don't need to repeat the installation. A plugin (a package of skills, connectors, and sub-agents) that you add in Claude on the web or in Claude Desktop is saved to your Claude account, not to the computer you used. You can add and use plugins in chat on the web, in the Chat tab of Claude Desktop, and in Claude Cowork, and they follow you across those places. They also reach Claude Code in your terminal when you sign in there with the same account. That sync needs Claude Code v2.1.273 or later and doesn't happen with an API key sign-in or on a cloud provider.